Generating a test dataset, running an evaluation (an eval) and grading the results are taught together in the Claude Academy course "Claude with Amazon Bedrock". Grading is covered in two forms, model based and code based, and a lesson on a typical eval workflow comes ahead of the dataset lesson. A learner looking for this material should open the module titled "Prompt evaluations".